For Docker Compose rollbacks of self-hosted Claude Managed Agents, `CMA_SANDBOX_WORKSPACE_KEEP` needs handling in the files and in the shell. It sets the limit for idle cleanup, which deletes idle sessions' `/workspace` files. Put this line in the old and the new `.env`, adding it where it's missing, because the default limit is 7 days:

```bash
CMA_SANDBOX_WORKSPACE_KEEP=0
```

The line is safe on a release that has no idle cleanup. A terminal value overrides the `0`, so before the redeploy, run:

```bash
unset CMA_SANDBOX_WORKSPACE_KEEP
```